# How to submit, wait for and read a Claude Batch API job in Python

The Batch API on the Claude API accepts a set of requests, processes them asynchronously within 24 hours, and bills every token in them at 50% off. With the Anthropic Python SDK, a job takes three steps. In the code, `MODEL` holds a Claude model string, `SYSTEM_PROMPT` holds a system prompt, and `claims` is a list of records with `id` and `summary` fields.

**1. Submit.** Pass a list to `client.messages.batches.create`. Every entry has two keys: `custom_id`, a label that identifies the request, and `params`, which holds the parameters that an ordinary `client.messages.create` call would take.

```python
import time
import anthropic

client = anthropic.Anthropic()

batch = client.messages.batches.create(
    requests=[
        {
            "custom_id": c["id"],
            "params": {
                "model": MODEL,
                "max_tokens": 1024,
                "system": SYSTEM_PROMPT,
                "messages": [
                    {"role": "user", "content": f"Claim {c['id']}: {c['summary']}"}
                ],
            },
        }
        for c in claims
    ]
)
```

**2. Wait.** Retrieve the batch by its ID and keep checking until `processing_status` reads `"ended"`.

```python
while client.messages.batches.retrieve(batch.id).processing_status != "ended":
    time.sleep(10)
```

**3. Read.** Loop over the results, confirm that each one succeeded, and take the response from `res.result.message`.

```python
for res in client.messages.batches.results(batch.id):
    if res.result.type == "succeeded":
        print(res.custom_id, res.result.message.usage)
```

Match responses to inputs by `res.custom_id` rather than by position. When the Claude Cookbook's cost optimization guide of August 9, 2026 submitted claims CLM-001 through CLM-010 in numerical order, the results began with CLM-005, CLM-009 and CLM-001.